# Event Listeners in the Zoom Meeting SDK for Web

The Zoom Meeting SDK for Web reports what happens in a meeting through events. The partner-built Zoom plugin in Anthropic's `anthropics/knowledge-work-plugins` repository includes a troubleshooting guide that explains why event callbacks sometimes stay silent.

For `inMeetingServiceListener` events that never trigger, the guide names three causes. The first is late registration. A listener may be registered before or after init, provided the SDK is ready:

```javascript
ZoomMtg.inMeetingServiceListener('onUserJoin', callback);
```

The second cause is a misspelled event name. Names are case-sensitive, so `'onUserJoin'` works, while `'OnUserJoin'` and `'on-user-join'` do not.

The third cause is that the meeting has not been fully joined. Events should be expected only after the join call reports success:

```javascript
ZoomMtg.join({
  success: () => {
    // Now events will fire
  }
});
```

Component View, the SDK view that is driven through a `client` object, has its own vocabulary. Its `client.on()` method takes different names, and callbacks registered under the other names never run:

```javascript
client.on('connection-change', callback);  // Not 'onMeetingStatus'
client.on('user-added', callback);          // Not 'onUserJoin'
client.on('user-removed', callback);        // Not 'onUserLeave'
```

Debug logging is available in both views. In Client View, passing `debug: true` to `ZoomMtg.init()` sends logs to the console. In Component View, the same flag goes to `client.init()`. For debugging on mobile devices, the guide recommends vConsole, created with `new VConsole()`.